"We only ever show the text, so why keep anything else?" That reasoning led the author of a beekeeping advice chatbot to append just `message.text()` to the history after each turn. The bot uses the Claude API Rust SDK (beta) with compaction, the beta feature switched on by `compact-2026-01-12`, and here the shortcut causes a loss.

With compaction on, a reply can contain compaction blocks alongside its text. `message.text()` returns only the text, so rebuilding the history from it drops those blocks. Passing the whole reply to `add_message` keeps them:

```rust
let message = client.beta().messages().create(&params).await?;
println!("{}", message.text()); // for display
params = params.add_message(message); // keeps compaction blocks
params = params.add_message(BetaMessageParam::user("How do I spot mites?"));
```

`params` needs to be declared `let mut`. A reply that is empty, refused or cut off in a tool call should not be added.